A developer at a corporate training firm is planning an app that manages the company's video library in Zoom, and she wants to see how the permissions are laid out before writing any code. The partner-built Zoom plugin for Claude, in the anthropics/knowledge-work-plugins repository, has an oauth skill with a granular OAuth scopes reference that pairs each Zoom API endpoint with its scope strings. It sorts Zoom Video Management endpoints into five groups: Channels, Permissions, Playlists, Videos and files. All of these scopes begin with `video_mgmt:`, and each appears in two forms, a plain one and one ending in `:admin`:

```
video_mgmt:read:channel
video_mgmt:read:channel:admin
```

Other Zoom products in the same reference list a third form ending in `:master`, but no Video Management endpoint does, so she leaves that suffix out of her plan.